Anthropic's Enterprise AI Transformation Guide presents a three-step approach to driving enterprise AI transformation at scale, which the company describes as "proven." According to Anthropic, it developed the approach while working alongside industry leaders. The guide's foreword names three of them as examples: Cox Automotive, Thomson Reuters and NBIM.